**Approval before every MCP call**

User approval is required ahead of each call to a Model Context Protocol (MCP) tool when a Claude Managed Agents (beta) toolset keeps its default settings. An agent that calls `get_issue` and then `add_issue_comment` needs two approvals, one per call. The behavior can be changed through `permission_policy`, and Amazon Bedrock starts from another default. On the other platforms, the default policy of the `mcp_toolset` is named `always_ask`.